Alpic is a listing in the Claude marketplace for people who host MCP Servers and MCP Apps on Alpic, also written Alpic.ai. Its short description reads "Manage your MCP Servers and MCP Apps hosted on Alpic". The listing names three activities that it supports: managing projects, debugging deployments and checking analytics. These apply to any MCP server or MCP App that a user hosts with Alpic.ai.